# Code Review: A One-Line Bug Fix from Claude Opus 4.6 That Grew

A developer asked a coding agent running Claude Opus 4.6 to fix an off-by-one error in a pagination function. The fix was correct, but the diff was much larger than the bug. Claude Opus 4.5 and Claude Opus 4.6 both tend to overengineer, adding files, abstractions and flexibility that weren't requested. The reviewer tied each comment to a rule in Anthropic's sample prompt for minimizing overengineering.

**Comment 1: neighboring functions were refactored, and a new option was added.** The scope rule rules out features, refactors and "improvements" beyond the request. Code around a bug fix needs no cleanup, and a simple feature needs no extra configurability.

**Comment 2: docstrings and type annotations appeared on untouched functions.** The documentation rule says unchanged code gets no new docstrings, comments or type annotations. Comments belong only where the logic isn't self-evident.

**Comment 3: an internal call gained a fallback for a value it can never receive.** Under the defensive coding rule, scenarios that can't happen get no error handling, fallbacks or validation. Claude should trust internal code and framework guarantees. Validation goes at system boundaries, meaning user input and external APIs.

**Comment 4: a utility module wraps an operation used once.** The abstraction rule excludes helpers and utilities for one-time operations, along with designs for hypothetical future requirements.

**Resolution.** The team added the sample prompt to the agent's instructions. It begins with the lines below and continues with the four rules described above:

```text
Avoid over-engineering. Only make changes that are directly requested or clearly
necessary. Keep solutions simple and focused:
```